A product manager at a security startup is planning a tool that runs attack simulations for clients. She has budgeted for testing and logging and assumes the launch checklist ends there.

Her plan falls under the Anthropic Cyber Defender Program Requirements (version 1.0, effective November 16, 2026), which apply to organizations approved to offer managed services or constrained products through the Cyber Verification Program (CVP). A constrained product, called a Constrained Offering, that is approved at the Red Team Access tier also needs a formal review for productizing with Red Team Access capability. Her company must also meet any added requirements that Anthropic sends in writing. An offering above the Defense Access tier counts as an Offensive Constrained Offering, and its extra requirements depend on the product. Anthropic provides them in writing before issuing the Offering Approval, the approval that states the access tier, and her company must meet and maintain them.